`IMeetingAICompanionCtrlEvent` is the interface that a class implements to receive controller-level AI Companion events in the Zoom Meeting SDK for Windows. An instance is registered with `SetEvent` on `aiCtrl`, the `IMeetingAICompanionController`. The example class in the partner-built Zoom plugin of Anthropic's knowledge-work-plugins repository, `AICompanionCtrlEventHandler`, overrides five callbacks: `onAICompanionFeatureTurnOffByParticipant`, `onAICompanionFeatureSwitchRequested`, `onAICompanionFeatureSwitchRequestResponse`, `onAICompanionFeatureCanNotBeTurnedOff` and `onHostUnsupportedStopNotesRequest`.

```cpp
// Register controller event handler
AICompanionCtrlEventHandler ctrlHandler;
aiCtrl->SetEvent(&ctrlHandler);
```